**Create a Message (beta): cloud platform variants**

Create a Message is the beta Messages API endpoint that takes a list of input messages and returns Claude's next message. Besides the direct Claude API at `https://api.anthropic.com/v1/messages`, it has example curl requests for Claude Platform on AWS, Google Cloud (Anthropic managed), Microsoft Foundry and Google Cloud (Google managed), among others. Each variant has its own URL and its own way of authenticating. Google Cloud (Google managed) differs in one more respect: the model ID goes in the URL and the API version goes in the JSON body.